A value present in the input can vanish from a successful structured outputs response on Claude Mythos Preview or a model numbered 5.5 or lower. Suppose a schema lists `notes`, `name`, `email` and `age` in that order, with only `name` and `email` required, and the output is:

```json
{
  "name": "John Smith",
  "email": "john@example.com",
  "age": 35
}
```

Claude skipped the optional `notes` by starting at `name`, and returning to a skipped property is impossible once a later one is written. The rule behind this is property ordering: on these models, output follows the sequence in the schema, regardless of which properties are required.